**We picked Claude Fable 5.1 mainly for the million-token window. Is anything cheaper that still takes inputs that large?**

Every model in the current lineup qualifies. Claude Fable 5.2, Claude Opus 5.6, Claude Sonnet 5.6 and Claude Haiku 5.5 each have a 1M-token context window and a 128K max output, the same as Claude Fable 5.1. All four have lower base prices than its $10 / $50:

| Model | Input / output per million tokens |
| :---- | :---- |
| Claude Fable 5.2 | $8 / $40 |
| Claude Opus 5.6 | $4 / $20 |
| Claude Sonnet 5.6 | $2 / $10 |
| Claude Haiku 5.5 | From $0.10 / $0.50 |

The Claude Haiku 5.5 figures are starting prices, as the word "from" indicates.